**Brand Voice plugin: resolving the save path**

The guideline-generation skill in Tribe AI's Brand Voice plugin saves brand voice guidelines to `.claude/brand-voice-guidelines.md`. It tells Claude always to resolve that path relative to the user's working folder, never relative to the current working directory, and to confirm the working folder path before writing. The skill gives a reason for the rule: the agent's working directory may not be the user's project root. This applies especially in Cowork, where plugins run from a plugin cache directory.